**`workspace_policy_violation` on an EFS detach**

`workspace_policy_violation` is the error Anthropic returns when an Admin API detach of a customer-owned Amazon S3 bucket conflicts with the organization's policy under Enterprise Frontier Safeguards (EFS, beta). The request in question sets `inference_data_privacy.safeguards_storage` to type `internal` and `inference_data_privacy.human_review` to type `enabled`. For a workspace that keeps Sealed Safety Data, it is refused if the policy requires customer-owned storage or requires Anthropic Human Review to be off. The fix is to change the policy first and then send the request.